Claude in Microsoft Foundry supports fast mode for Claude Fable 5.2 on deployments hosted on Anthropic, and it does so with a dedicated model ID. Requests go to a `claude-fable-5-2-fast` deployment and leave out `speed`. This differs from the Claude API, where fast mode is a setting in the Messages API request. Code migrating to Claude Fable 5.2 on Foundry should remove `speed: "fast"`.